**Q: I ramble in my voice memos and correct myself halfway through a sentence. Which number will the proposal-builder skill go with, and what if the audio is muddy?**

The skill, in Anthropic's Small Business plugin, tells Claude to treat interruptions and self-corrections as real. Its example is an owner saying "call it four units — no, five, there's one on the back roof". The answer is five, and because the owner nearly missed that unit, the back roof deserves a note.

If the audio is unclear on a number, Claude is told not to guess. It should flag the figure with a timestamp so you can confirm it before the proposal is sent: "couldn't make out the tonnage at 0:47 — confirm before this goes out."